**Q: How do I show Claude's reply as it's being written? Also, a streamed reply of mine ended with "refusal". What does that mean?**

Message streaming is the feature you want. With it, a Messages API response reaches you incrementally, as server-sent events, while it is being generated.

The value you saw comes from streaming refusals. When streaming classifiers stop a response for a possible policy violation, the streamed response ends with `stop_reason` set to `"refusal"`. To detect this case in your client, check the `stop_reason` of the streamed response for that value.